Whether to retry an uncovered inclusion proof request on the beta Access Transparency transparency log depends on where your `leaf_index` came from, and only you know that. An index taken from an event the Activity Feed served will shortly fall under a newly published checkpoint (the signed statement covering the log's entries), so a short delay suffices. An index the feed never served has no such guarantee. Both situations look the same from `GET /v1/compliance/transparency_log/inclusion`, which answers `404`.